**Finding the release that brought the organization endpoint to C# on Google Cloud**

A C# developer who needs the organization endpoint through the Google Cloud integration of Anthropic's C# SDK has to look past the 0.2.0 release of 2026-10-14, because the endpoint arrived afterward. It was introduced on 2026-10-20, alongside the adoption of the v1 endpoints. The package and version responsible were Anthropic.GoogleCloud and 0.3.0, from the anthropics/anthropic-sdk-csharp repository.